The address mcp.equibles.com is where the connector bundled with the Equibles plugin for Claude connects, according to the plugin's Claude marketplace listing. The connector carries the same name as the plugin, Equibles, and appears first among the included items. The plugin as a whole is listed for stock research on live market data, covering topics such as prices, options and financials.